# How to make Claude Code check its work before it stops

The `Stop` event is a per-turn hook event in Claude Code. Attaching a prompt hook to it lets a Claude model judge whether Claude may finish.

**1. Add the hook.** This configuration asks the model whether all tasks are complete:

```json
{
  "hooks": {
    "Stop": [
      {
        "hooks": [
          {
            "type": "prompt",
            "prompt": "Evaluate if Claude should stop: $ARGUMENTS. Check if all tasks are complete."
          }
        ]
      }
    ]
  }
}
```

**2. Confirm the required fields.** The handler needs only `type`, set to `"prompt"`, and `prompt`, the text sent to the model. `$ARGUMENTS` stands in for the hook's input JSON. A prompt without it gets the JSON appended.

**3. Adjust the optional fields if you need to.** There are three:

- `model` chooses the evaluator. When it is unset, Claude Code uses the model it uses for background functionality.
- `timeout` is measured in seconds and defaults to 30.
- `continueOnBlock` defaults to `false`. On the events it applies to, `true` sends an `ok: false` reason back to Claude and continues instead of ending the turn.

**4. Know the outcomes.** When the model replies `ok: false` on `Stop`, Claude receives the reason and the turn goes on, so this hook works without `continueOnBlock`. The exception is a reply that also sets `impossible: true`, which means the model judged that the condition can never be satisfied. Claude Code then allows the stop and the turn ends. `SubagentStop` follows the same rule, while other events and agent hooks ignore `impossible`.